**Q: While debugging on Linux I pointed Claude Code at something under `/proc`, and it answered `Cannot use '<path>': it is or leads to a device or process file`. What path will it accept?**

Give Claude a path that doesn't lead into `/proc` or `/dev`. Claude Code shows this message when the path, printed where `<path>` appears, is a device or process file. The words "or leads to" matter as well: a path that ends up in one of those two directories triggers the message even if it looks ordinary, so check where your path actually goes before you hand Claude a replacement.